**A silent export fails after five minutes**

Elif, an operations analyst, asks Claude Code to run an export through a remote tool. The export sends nothing back until it is done, and the call fails after five minutes.

She is hitting Claude Code's idle limit for MCP (Model Context Protocol) tool calls. By default, a call with no response or progress fails after five minutes on HTTP, SSE, WebSocket, and claude.ai connector servers, and after 30 minutes on stdio servers. IDE and SDK in-process servers have no idle limit.

Elif can change the limit with `CLAUDE_CODE_MCP_TOOL_IDLE_TIMEOUT`, in milliseconds, where `0` means no idle limit:

```bash
CLAUDE_CODE_MCP_TOOL_IDLE_TIMEOUT=1200000 claude
```

That allows 20 idle minutes. Alternatively, a longer `timeout` field in the export server's configuration entry lets that server's calls stay idle for that long.